An error parser for the Claude API can count on JSON in every error response, but not on a closed list of error kinds: under the API versioning policy, new `type` values can show up and the values inside the objects can expand. Two values are always present, one classifying the failure and one describing it. They are `type` and `message` in the top-level `error` object, and a `request_id` field supports tracking and debugging.

```json
{"type": "error", "error": {"type": "not_found_error", "message": "The requested resource could not be found."}, "request_id": "req_011CSHoEeqs5C35K2UUqR7Fy"}
```